Reachable at https://platform.claude.com/, the Claude Console is a browser-based workspace for prompts. A developer uses it to craft a prompt for Claude and then test it, with both steps happening directly in the browser. Anthropic lists the Claude Console among its getting-started resources for Claude, next to the Quickstart, Choosing a model, Pricing and Model deprecations pages.